**`\uXXXX` escapes in Claude Code JSON output**

Three groups of characters started appearing as `\uXXXX` escapes inside Claude Code's JSON strings on October 26, 2026: DEL, C1 control characters and Unicode format characters. A program that parses the JSON gets the same values as before. The change shipped in Claude Code 2.1.311 and covered two kinds of output, `--output-format json` and `stream-json`.